Test runs fail one after another when a fishing-charter company points its trip-report generator at `claude-sonnet-5-6`. The Messages API code dates from Claude Sonnet 4, and it caps reasoning, tunes randomness, writes the first words of the reply and insists on one tool.

Each habit returns errors on Claude Sonnet 5.6 for code coming from Claude Sonnet 4, Claude Sonnet 4.5 or Claude Haiku 4.5:

- Thinking budgets: omit `thinking` or set its type to `"adaptive"`.
- Sampling parameters: omit `temperature`, `top_p` and `top_k`.
- Prefill: don't end `messages` with a prefilled assistant turn.
- Forced tool use: set tool choice to `auto` or `none`, not `any` or `tool`.

The company's newer booking script was written for Claude Sonnet 4.6. There, the settings that start returning errors are thinking budgets, sampling parameters and forced tool use. The rule against prefill still applies to requests sent to Claude Sonnet 5.6.